Idle SDK sessions in the Claude Agent SDK for TypeScript had their memory use improved in version 0.3.329. Once a session has been idle for 30 seconds, large tool result data that no model request reads is released. There is one exception: the data is not released while Remote Control is on.